# Why a customer-managed key needs stored data on Claude Platform

Customer-managed encryption keys (CMEK) encrypt data that is stored. That single property decides which Claude Platform workspaces can accept a key.

Under legacy zero data retention (Legacy ZDR) on Claude Platform, Anthropic doesn't store your prompts or responses. With no stored prompts or responses for a key to encrypt, CMEK and Legacy ZDR can't share a workspace.

The label "ZDR" doesn't settle the question by itself. Enterprise Frontier Safeguards (EFS), currently in beta, is also zero data retention, but it works differently: the workspace's Sealed Safety Data is written to storage that you own. Because that data is written somewhere, a key has work to do. When you attach a key to an EFS workspace on Claude Platform, Anthropic encrypts the Sealed Safety Data under your key before writing it to your bucket.

Only two kinds of Claude Platform workspace are therefore eligible for a key:

1. A workspace with **Standard data retention**, which keeps data for 30 days.
2. A workspace that uses EFS (beta).

A workspace still on Legacy ZDR falls into neither group and can't take a key as it stands. The useful test is whether the workspace uses Standard data retention or EFS, since one ZDR arrangement on Claude Platform accepts a key and the other doesn't.